The maintainer of a mapping service runs an MCP server, which supplies tools to Claude Code, over a WebSocket connection. His tool descriptions are long and some of his messages are very large. He wants to know the limits on both.

Claude Code 2.1.295 changed each one. MCP tool descriptions that the model loads through tool search are cut at 16,384 characters instead of 2,048, so his 6,000-character description fits when it is loaded that way.

The other change is a restriction. On WebSocket (`ws`) MCP servers, a message over 16 MiB is no longer parsed, and it closes the connection. The other transports already had this limit. To avoid a closed connection, he keeps each message from exceeding 16 MiB.